"Historical data doesn't guarantee future performance" is the last of four cautions attached to a financial ratio skill for Claude. Two others concern industries: benchmarks are only general guidelines, and some ratios may not apply to every industry. The remaining caution is that accurate financial data is required. All four are the limitations listed for analyzing-financial-statements, a custom skill in Anthropic's claude-cookbooks GitHub repository.